A composition input schema lets a Model Context Protocol (MCP) `Tool` accept alternative arguments. In this `inputSchema`, valid under the 2026-07-28 schema, the tool takes either an `id` or a `name`. Both properties and their types are declared at the root, and each `oneOf` branch states nothing but which property is required, because types inside a non-matching branch would not be enforced.

```json
"inputSchema": {
  "type": "object",
  "properties": {
    "id": { "type": "string" },
    "name": { "type": "string" }
  },
  "oneOf": [{ "required": ["id"] }, { "required": ["name"] }]
}
```